`/usage` and OpenTelemetry totals in Claude Code v2.1.326 and later include Claude Code's own auto mode classifier requests, the requests it makes to check actions when the server's checks aren't reaching the session. This applies when you use credentials such as an API key, a cloud account, or an Enterprise `/login` sign-in. The session transcript doesn't show the individual classifier requests.